# Lab exercise: from `curl` scripts to `ant` and the SDK

**Starting point.** A prototype on Claude Platform consists of shell scripts that call the Claude API with `curl`. Some scripts set up an agent, and others run a task for each incoming request. The goal is to give each script a better home.

**Step 1: build the CLI.** The lab machines have Go, so the Anthropic CLI (`ant`) is built from source. This requires Go 1.26.11 or newer.

```sh
go install github.com/anthropics/anthropic-cli/v2/cmd/ant@latest
```

**Step 2: sort the scripts by how often they run.** Put anything executed once per deploy or occasionally by hand in one group, and anything executed on every task or turn in another. The first group maps to CLI usage such as `ant apply`, `list`, `retrieve`, `archive` and `--debug`. The second maps to SDK calls in application code: `sessions.create()`, `events.stream()` and `events.send()`.

**Step 3: rewrite the first group with `ant`.** Every Claude API resource has a subcommand. Delete the hand-written JSON, because `ant` takes typed flags or YAML on stdin and builds the body. Delete the manual `anthropic-beta` headers as well: subcommands with the `beta:` prefix set the correct header automatically.

**Step 4: move the second group into the application.** These scripts deal with sessions, which are dynamic. The application should open a session per task through the SDK, stream that session's events, react to tool calls and integrate the outcome into the product.

**Check.** After the rewrite, no per-request work remains in shell, and no setup script contains a JSON literal.